**Pass or drop each request: the Playwright wiring in two languages**

Each intercepted request should continue when your URL check accepts it and be aborted when the check fails. With Playwright driving Claude's browser toolset (in beta), the TypeScript driver class sets this on its browser context:

```typescript
await context.route("**/*", (route) =>
  isAllowed(route.request().url()) ? route.continue() : route.abort("blockedbyclient")
);
```

Python puts the logic in a method of a `BetaAbstractBrowserToolset20260801` subclass, registered through `context.route("**/*", self._guard)`:

```python
def _guard(self, route):
    if not is_allowed(route.request.url):
        return route.abort("blockedbyclient")
    route.continue_()
```

`isAllowed` and `is_allowed` stand for the boolean check shared with your URL policy. Expect gaps: `context.route` used this way misses redirect hops, service-worker requests and WebSocket handshakes.